A button in your product that creates the link on click suits Anthropic's Verification Portal better than a prepared email does. The reason is timing: a user profile enrollment link stops working about an hour after you create it, and an email may sit unread longer than that. An admin or owner of the customer's Anthropic organization has to both open the link and log in within that window. When they miss it, the portal tells them to ask your platform for another link, under the message **This invitation has expired**.